A backend developer has spent the afternoon with Claude Code on a mix of test fixes, styling tweaks, and endpoint changes. The session is getting long, and the endpoint work is what he can't afford to have blurred when the conversation gets condensed.

Claude Code lets him steer compaction, the step that turns the conversation into a summary as context fills up. There are two ways. For this session, he runs `/compact` with a focus:

```
/compact focus on the API changes
```

For a standing preference, he adds a section titled "Compact Instructions" to CLAUDE.md, the markdown file that holds his project's persistent instructions, and describes there what should be preserved. Without such guidance, the summary keeps his requests and key code snippets, but detailed instructions from early in the conversation may be lost.